# Briefing for gateway administrators: Claude apps gateway changes in Claude Code 2.1.281

Claude Code is Anthropic's agentic coding tool, and its 2.1.281 release added four configuration options to the Claude apps gateway. Two apply to Bedrock upstreams, the routes through which the gateway sends requests to Amazon Bedrock. The other two concern Claude Desktop policy and telemetry.

**Calling Bedrock as an assumed role.** A Bedrock upstream can now carry `assume_role`. With it, the gateway assumes an IAM role through STS and calls Bedrock as that role. The role can live in another AWS account if needed, and the gateway can optionally use one session per developer.

**Applying a guardrail.** An upstream can also carry `guardrail: {id, version}`, which identifies an Amazon Bedrock guardrail. The guardrail is applied to every request sent through the upstream. This option comes with a rule: set it on all Bedrock upstreams or on none of them.

**Newer Claude Desktop keys.** The gateway's `desktop` policy blocks gained support for newer Claude Desktop keys. Among them are `blockReadsOutsideWorkingDirectories` and `disableBypassPermissionsMode`.

**Fixed telemetry labels.** The gateway config now accepts `telemetry.resource_attributes`. Its purpose is to put fixed labels on telemetry, and it covers Claude Desktop sessions and `/login` sessions.

| Option | Where it goes |
|---|---|
| `assume_role` | Bedrock upstreams |
| `guardrail: {id, version}` | All Bedrock upstreams, or none |
| `blockReadsOutsideWorkingDirectories`, `disableBypassPermissionsMode` | `desktop` policy blocks |
| `telemetry.resource_attributes` | Gateway config |